**New to this. Every time someone starts a thread with Claude in our Slack channel, we re-explain what the channel is for and how we like answers written. Can we set that once?**

You can, with the **Channel instructions** field on the channel's Configure page in Claude Tag. Whatever you write there is standing guidance that Claude reads in every new session in that channel. Use it for the channel's purpose, its conventions, the tone replies should take, and anything Claude should do or avoid there. To reach the field, send `@Claude !configure` in the channel or click **Configure** in the footer of a Claude reply. Channel members can write it while signed in to their Claude organization on claude.ai, unless an admin has restricted editing.